**Q: I'd like to look back over several days of work with my coding agent and see which files I touched most and what got learned. Does Cognee Memory have anything for that?**

The cognee-digest component does this. It belongs to the Cognee Memory plugin for Claude Code and produces a multi-day digest of the user's own coding-agent sessions. According to the plugin's marketplace listing, the digest shows sessions per day and per project, the most-edited files, and every lesson that Cognee distilled into the knowledge graph during that window. A separate component, cognee-standup, builds a per-project status update that includes what was left open.